**Preparing for a customer call from Slack**

Someone with a 2pm call with Initech may want the account history and recent activity from the CRM alongside whatever teammates have said in the Slack channel lately. One message to `@Claude` returns the two together, as long as the channel has the required Go-to-market connection:

```text
@Claude brief me on Initech before my 2pm: account history, recent activity, and anything discussed in this channel lately.
```

The result is Claude Tag's pre-call brief.